**Q: Some of our product photos sit on disk and others are already on our website. Does the Claude Messages API handle both, and how do I pick?**

Both cases work. An image block has a `source` object, and the `type` inside it tells the API how the picture is delivered. For a file on your machine, use `"type": "base64"` and send the encoded bytes inline with the request. For a photo hosted online, use `"type": "url"` and pass its address. In the Python SDK, the two blocks look like this, with `image_data` holding the base64 string of a local file:

```python
local_block = {"type": "image", "source": {"type": "base64", "media_type": "image/png", "data": image_data}}
hosted_block = {"type": "image", "source": {"type": "url", "url": "https://example.com/image.png"}}
```

Either one goes into the user message's `content` list beside your text block.